**Is a partly streamed, then declined, Claude response free?**

It is not. If `claude-fable-5-2` declines partway through a stream, normal rates apply to that declined run. Should another model then take over the request inside the same Claude API call, its work is priced separately, according to that model's own rates. The takeover is the refusal fallback feature, a beta switched on with the `fallbacks` parameter and an `anthropic-beta` header such as `server-side-fallback-2026-07-01`. The normal-rates statement concerns mid-stream declines specifically and does not settle how a decline before any output is charged.